A novelist writes her requests to an AI as tidy outlines, with pound-sign headings, bolded words and nested bullets, and she would like plain paragraphs back. One thing she can change is the look of her own request. According to Anthropic's "Best practices for prompt engineering for 2026", the formatting style used in a prompt may influence the style of the AI's response. The article lists this among its ways to control output format and names it "Match your prompt style to the desired output".

Its advice is direct: "If you want minimal markdown, reduce markdown in your prompt." Markdown is the markup behind those headings, bold words and bullets. The novelist can rewrite her outline as a few ordinary sentences. The article says the prompt's style "may" influence the response, so this is a possible effect rather than a guarantee.